**Q: What does the dd-meeting-prep skill have me ask a management team about sales and competitors?**

Two topic groups in its management presentation template cover that ground. In dd-meeting-prep, a skill in the private-equity plugin of Anthropic's anthropics/financial-services repository, the Revenue & Growth group asks management to walk through revenue by customer, segment and geography, and to say whether growth is driven by price, volume or new customers. It also asks what the sales cycle looks like, how the win rate has trended, and where the biggest growth opportunities lie in the next 3-5 years.

The Competitive Positioning group has three lines: "Who do you lose deals to and why?", "What's your moat? How defensible is it?" and "How do customers evaluate you vs. alternatives?"